Building a provider network, identifying referral partners and analyzing provider availability all start with finding who practices a given specialty in a given area of the United States. A user can ask Claude by ZIP code ("Search for nurse practitioners in ZIP code 90210"), by city ("Find all cardiologists practicing in Boston, Massachusetts") or for facilities ("Find all general acute care hospitals in New York"). These searches run through the NPI Registry connector, which accesses the CMS NPPES registry.